Sessions on the review role labeled `anthropic-efs-review-cases` or `anthropic-efs-review-responses` each hold every grant of the role apart from removal, and neither can delete anything from a customer-held Amazon S3 bucket under Enterprise Frontier Safeguards (EFS) on Claude Platform. These labels are source identities, which name a session's job. Erasing versions under `review-cases/*`, `review-summaries/*` or `review-notices/*` needs a third identity, whose only S3 actions are `s3:ListBucketVersions` and `s3:DeleteObjectVersion` on those prefixes. Only Anthropic's roles `anthropic-review-broker-cases` and `anthropic-review-broker-aws` may use it, and the CloudFormation template names it `anthropic-efs-review-removal`.